A recipe-planning app already runs on a current-generation Claude model with a well-tuned prompt. Quality is fine, the bill is higher than the developer likes, and she only wants to trim it.

This is steady-state tuning, a case where starting from the current position is defensible. She should sweep effort downward from her present setting, checking each level against her eval. She should also always add one more probe: the next model tier up at low effort.

That probe closes a blind spot. A bottom-up sweep that finds quality fine and cost high has no reason to escalate to a stronger model. If the tier above at low effort happens to be both cheaper and better, the sweep would never test it. Measured cost bands of adjacent tiers overlap, which makes the probe unsafe to skip.